Asking AI for help getting tasks done, and relying on it as a trusty assistant, describes how most people use AI. The pattern stands in contrast to multiplayer AI, which looks more like building a human-agent team. In the Claude Academy course "Building Effective Human Agent Teams (Beta)", this common assistant-style use goes by the name single-player AI, or single-player mode.